Voice transcription in Claude Code is tuned for coding vocabulary, and the tuning applies in both hold mode and tap mode of voice dictation. Common development terms such as `regex`, `OAuth`, `JSON`, and `localhost` are recognized correctly. Claude Code also adds the current project name and the git branch name as recognition hints, and it does so automatically.